A retired machinist wants help thinking about his crypto holdings in light of what the market is doing. An assistant that sees only prices would miss what he owns, and one that sees only his account would miss the market. He also wants to remain the one in charge.

The listing for Gemini MCP in the Claude plugin marketplace on claude.com speaks to this combination. Gemini MCP is the plugin that brings the Gemini digital-asset exchange into Claude, and the listing presents it as "a safe, transparent bridge that lets AI assistants reason over both the market and your portfolio while keeping you firmly in control." The market side comes from real-time access to Gemini's public market data. The portfolio side comes from read-only access to the user's own trading data. The listing adds that the server never stores credentials or moves funds.